**Q: New to skills on the Claude API. What is a Skill Version's id actually for?**

It is the unique identifier of that Skill Version, and it does two jobs. First, it addresses the version in paths. For example, the Delete Skill Version endpoint, `DELETE /v1/skills/{skill_id}/versions/{version}`, takes the version ID as its `version` segment, except for requests carrying the `skills-2025-10-02` beta header, which use the version's Unix epoch timestamp there. Second, the id pins the version in references, so a reference points at that particular version. In the delete response, read this value from `skill_version_id`; the `id` field there has the same value but is deprecated.